**Running a task with memory in Cowork Memory**

When a Cowork user says "pick up where we left off" or "continue working on", the request is for a task to be carried out with earlier context available. The Cowork Memory plugin has a skill for such requests, and for "build this", "fix Z", "implement Y" and "do X" as well. It executes the task using memory for context. The plugin's listing calls it "the memory-aware task runner", and its name is `do`.